A support lead at a software company finds that the customer messages her AI agent writes are close, but the first draft keeps falling short of what she would send.

Anthropic's March 2026 article "Common workflow patterns for AI agents—and when to use them" matches this problem, first-draft quality not being good enough, to the evaluator-optimizer workflow. One agent generates content, another evaluates it against specific criteria, and the generator refines the content based on that feedback. Anthropic says the pattern suits technical documentation, customer communications, and code generation against specific standards.

The benefit is that it can generate better outputs through structured feedback loops. The tradeoff is that it multiplies token usage and adds iteration time. Anthropic advises adding such loops only when the quality improvement can be measured, so she needs a way to measure it first.